**When the origin of a reply mode reads `default`**

A reply mode describes how Claude takes part in a Slack channel, and in Claude Tag only a channel stores one. If a mode is stored, the channel is reported as its origin. If none is stored and the `include_inherited` argument is set to `true`, the reported origin is `default`. The Anthropic Terraform provider (public beta) exposes this origin in its `anthropic_beta_claude_tag_slack_workspaces` data source, under the read-only attribute `items.sources.reply_mode`.

```
items.sources.reply_mode   (Attributes, read-only)
```